**Q: If I give srt-proxy a `--parent-proxy` and that parent goes down, it falls back to connecting directly, right?**

No. `srt-proxy`, the standalone HTTP proxy of Anthropic Sandbox Runtime, has no fallback when the parent is down. With `--parent-proxy`, every allowed request leaves in a CONNECT tunnel through the parent proxy, and nothing goes around it. `NO_PROXY` is ignored, so that variable cannot exempt a host, and plain HTTP is refused. The order of operations matters too: the decider, the separate process that approves or refuses each request, has its header edits and credential applied first, and the request then enters the tunnel to the parent.